**Using `settings.read` to change one key in Claude Code**

A `settings.read` hook in a Claude Code mod changes a single key by spreading the `value` from `next(e)` and setting that key on the copy. This JavaScript example turns off `spinnerTipsEnabled` in the merged settings. Single-source reads (`e.source` set) and denials (no `value`) pass through untouched. Affecting Claude Code's own reads requires v2.1.304 or later, and the built-in guard can skip the hook in installed or `--plugin-dir` mods on a Team or Enterprise login or a managed machine.

```javascript
on('settings.read', async ($, e, next) => {
  const read = await next(e)
  if (e.source || !read.value) return read
  return { value: { ...read.value, spinnerTipsEnabled: false } }
})
```